A circuit-board design assistant hands layouts to an autorouter that occasionally gets stuck. The developer set a ten-minute cap on pauses, assuming that a stuck route would be abandoned at that point. Next, the developer considers raising the cap to an hour to cut down on requests.

With async tools on the Claude API, the cap covers a single call to the wait tool, the tool that lets Claude wait for a slow result on a model that supports async tools. When the limit passes, the application answers that call, but the routing call stays running and Claude can call `wait` again. Giving up on a route that never finishes takes a separate step: the application has to end the call itself.

Very long pauses carry a cost as well. A wait that outlasts the cache's lifetime loses the cache, which is worth weighing before raising `max_wait_seconds`.